**Q: I work in applied cryptography and mostly hear about AI finding ordinary software bugs. Has Anthropic reported anything on the algorithms themselves, and with which model?**

It has. In an article dated July 28, 2026, titled "Discovering cryptographic weaknesses with Claude," Anthropic reported that its researchers had found weaknesses in cryptographic algorithms. The model they used was Claude Mythos Preview. Anthropic had written about that same model earlier, on April 7, 2026, in "Assessing Claude Mythos Preview's cybersecurity capabilities," which gave technical details on how the model was tested and called it "strikingly capable at computer security tasks."